**Settings that lock Claude Code's permissions**

`allowManagedPermissionRulesOnly`, `allowManagedHooksOnly` and `permissions.disableBypassPermissionsMode` together form the locked configuration for what Claude Code can do without asking. With them in place, only the admin's rules and hooks apply and bypass mode is off. A hook is a script, HTTP endpoint or MCP tool that Claude Code runs automatically at a fixed point in a session. Anthropic's enterprise guide to securing coding agents (November 23, 2026) contrasts this with the baseline, in which admins manage deny and ask rules and developers add their own allow rules.